**I'm drawing up the control flow for our backend. Which parts of a text editor tool session are Claude's, and which are ours?**

A session has six steps, and they alternate between your side and Claude's:

1. You send an API request containing the text editor tool and a user prompt.
2. Claude issues a `view` command to examine a file or directory.
3. Your application runs that command and returns the results.
4. Claude requests a modification, using a command such as `str_replace` or `insert`.
5. Your application makes the edit and returns the results.
6. Claude gives its analysis and explains what it found and changed.

Your backend owns the odd-numbered steps. Steps 4 and 5 depend on Claude deciding to edit, which it might not do.